**Where automatic resuming doesn't apply**

Automatic resuming lets the Claude SDK continue a paused turn on requests that enable Resumable Messages, which is in beta under the `resumption-2026-10-08` header. Three kinds of request fall outside it:

* Token counting requests.
* Requests through the Message Batches API.
* Requests where you set `thread` yourself without the SDK's thread helper. The C# and Go SDKs spell the field `Thread`.